**Q: Can I put Claude Fable 5.2 in a US Data Zone deployment on Microsoft Foundry?**

No. US Data Zone Standard requires Azure hosting, and Claude Fable 5.2 is hosted on Anthropic only. These Foundry models have no Hosted on Azure option:

- Claude Fable 5.2, 5.1, 5: `claude-fable-5-2`, `claude-fable-5-1`, `claude-fable-5`
- Claude Mythos 5.2, 5.1, 5 (all limited availability): `claude-mythos-5-2`, `claude-mythos-5-1`, `claude-mythos-5`
- Claude Opus 5.6, 4.7, 4.6: `claude-opus-5-6`, `claude-opus-4-7`, `claude-opus-4-6`
- Claude Opus 4.5 (deprecated): `claude-opus-4-5`
- Claude Sonnet 4.6: `claude-sonnet-4-6`

Anthropic-hosted deployments use the Global Standard type. Separately, Claude Mythos Preview is a research preview that invited customers can use on Foundry.